**Q: I've been treating the Tokens total on Claude Desktop's usage page as everything our provider charges for. Is that right?**

No. On the **Desktop usage** page for Claude Desktop third-party (Desktop 3P) deployments, the token totals leave out cached tokens, and your inference provider bills those too. The total on the page therefore doesn't cover all billed tokens.

To see cached tokens, click **Export**. The CSV file contains the input, output, and cached tokens, plus any estimated cost, of each member who matches the **Team** table's search. The search filters the export, so check it before downloading. All of these counts are approximate.